Tomasz added one line of HTTP middleware to his dental-office reminder service. It stamps every outgoing Amazon Bedrock call with an `anthropic-user-profile-id` header naming the dental practice. He plans to watch the error logs to confirm that it works.

Neither part of that plan holds up. The value is a user profile ID, which attributes a Claude request to an end customer, and Amazon Bedrock doesn't read it from that header. A request with the ID only in the header isn't attributed, and an error can't be relied on to expose the problem.

The ID has to travel in the request body, as a top-level field:

```json
{
  "user_profile_id": "uprof_011CZkZCu8hGbp5mYRQgUmz9"
}
```

The snippet shows only that field. The latest SDK client for `bedrock-mantle` places it there automatically. Bedrock's `Converse` API is the exception on placement and takes the field inside `additionalModelRequestFields`.